**Decision guide: using tres-asc845-swap-reprice-skill and setting its scope**

The tres-asc845-swap-reprice-skill belongs to the TRES Finance plugin for Claude Code. It reprices swap inflows (assets received) to match outflows (assets surrendered).

**Does the situation call for it?** The skill fits when a swaps or trade clearing account has a non-zero residual after month-end, or when a user wants ASC 845 (Nonmonetary Transactions) applied to a population of swap transactions. It also triggers on mentions of "setBatchUseCounterpartyFiatValue", "counterparty fiat value", "swap repricing", "clearing account net to zero" or "equal value exchange".

**Which account and which transactions?** The user must name the target ERP account, meaning the clearing account to zero out. Scope must be given as either a date range (`timestamp_Gte` / `timestamp_Lte`) or specific transaction hashes.

**Preview or change data?** Dry-run mode only previews. Execute mode makes changes, and no mutation runs until the user approves. The skill also asks for a currency, which defaults to USD.

**Filter by activity?** Activity tags are optional, and leaving them out includes all activities. Tags are passed on the TRES query like this:

```
tx_Classification_Activity_In: ["STAKING LOCKUP", "SWAP"]
```

This filter excludes transactions with `classification: null`, so the skill applies it only on the user's explicit request.

**What gets set aside?** A transaction with only outflows or only inflows is not a complete swap and is skipped. A subtransaction (an individual leg) with `isManualFiatValue == true` was already manually repriced, so the skill flags it for the user to review.